**If I leave out `thinking`, is thinking off on Claude Opus 5 and later?**

*My Claude API requests don't include a `thinking` parameter at all, so I figured the model isn't thinking. True for the Opus 5 and Sonnet 5 models?*

No. On Claude Opus 5+ and Claude Sonnet 5+, a request that omits `thinking` entirely gets adaptive thinking, the mode you'd otherwise request with `thinking: {type: "adaptive"}`. This Python SDK call to Claude Opus 5.6 never mentions thinking, yet it runs in adaptive mode:

```python
with client.messages.stream(
    model="claude-opus-5-6",
    max_tokens=64000,
    messages=[{"role": "user", "content": "Write a story"}]
) as stream:
    for text in stream.text_stream:
        print(text, end="", flush=True)
```

It's easy to miss, because thinking text on those models comes back empty unless you set `"display": "summarized"` inside `thinking`.